**A file to open elsewhere, or something that lives in Claude**

A bookkeeper needs two things this week: a spreadsheet that her client will open in Excel, and a cash-flow dashboard that she will keep adjusting and show to her business partner.

Claude handles these with two different features. File creation produces downloadable Word documents, Excel spreadsheets, PowerPoint presentations and PDF files. It hands her a file to download and open in other apps, which is right for the client's spreadsheet.

An artifact, by contrast, is an output such as a dashboard, deck or document that opens and updates right in Claude and is shared by link. That suits the dashboard. She asks for the first as an Excel spreadsheet to download, and for the second she adds, "Create this as an artifact."